**I run the proxy, not the app. The developers say their upgraded Anthropic SDK clients will send me `Authorization` and `X-Api-Key`. Can I pass both upstream untouched?**

No. Strip the `Authorization` header before you forward the request. The Claude API expects one credential for each request, and in this arrangement the two headers have different audiences: the token in `Authorization` is meant for your gateway, while the API key in `X-Api-Key` is meant for the Claude API behind it. This applies to traffic from clients built on the Anthropic C# SDK v13, Go SDK v2 or Java SDK v3, the versions that use API version `2026-10-21`, when they're set up to send a gateway token alongside a key. Once your gateway has used its token, the forwarded request should carry only the key.